A developer at a furniture retailer is adding a feature that drafts product descriptions with Claude. The calls come from the retailer's server and use the retailer's own Claude organization. After seeing mentions of app registration and approval pages, he assumes he must build a consent screen before sending any request.

He can skip that work. Calling Claude for your own product with your own organization's credentials does not require an OAuth app, which is a product's registration with Anthropic for Claude Platform OAuth. That beta service is for cases where other people approve something with their Claude account: signing in to a product (Signing in with Claude) or paying for its Claude usage through their own organization (Linked billing). The retailer needs neither, so he authenticates with the organization's credentials and continues building.